Bringing a new entity, customer or account into TRES Finance from start to finish is a multi-step job, and the official TRES Finance plugin for Claude Code includes a skill that orchestrates it. The plugin covers blockchain accounting workflows, ledger management and transaction analysis, and it can be found on GitHub in anthropics/claude-plugins-community. The skill in it that runs the full onboarding is named tres-onboarding.